**Finding out why a plugin scan warned or failed**

When an administrator allows a Claude plugin version whose security scan ended in warn or fail, a reviewer may want to see what the scan objected to. The Compliance API records this as codes: one principal code explaining the scan's own verdict, such as "covert-record-tampering", and a list of any additional codes from the same scan. The principal code is `reason` and the list is `secondary_reasons`. Both are optional and sit in the `scan` object of the `claude_plugin_security_scan_override_updated` activity returned by `GET /v1/compliance/activities`, and that object may itself be null.